**Our app has no request logging at all. Should I skip ahead and start fixing the obvious history rewrites for preserved thinking?**

Add request capture first; it is the opening change of a preserved-thinking migration. On models such as Claude Opus 5.5+ and Claude Sonnet 5.5+, the Claude API drops or rejects `thinking` blocks when earlier conversation content has been edited. The migration finds those edits, fixes them one at a time and proves each fix with the API's own response. Captured request bodies are the measurement channel for all of that: they get diffed in consecutive pairs and replayed against the API. Build the capture at the HTTP layer where possible, recording the body and the `anthropic-beta` header only.